**Features that combine with PDF support**

PDF support in the Claude API works together with three other features, each with its own purpose:

- Prompt caching improves performance when a document is analyzed repeatedly.
- Batch processing, through the Message Batches API, handles documents at high volume.
- Tool use has Claude extract specific information from documents so that it can serve as tool inputs.